A ferry operator keeps two versions of the agent that has Claude update sailing times in desktop software, one in Python and one in TypeScript. The developer wants both to turn a point into exactly the same whole pixel, with no fractions.

With the SDK computer toolset (beta in both languages), points arrive as screenshot pixels and the driver scales them. The pattern multiplies, divides and rounds down: `//` in Python, `Math.floor` in TypeScript.

```python
SCREENSHOT_SIZE = (1280, 720)
DISPLAY_SIZE = (2560, 1440)

def to_display(coordinate: list[int]) -> tuple[int, int]:
    x, y = coordinate  # refuse out-of-range points with ToolError first
    width, height = SCREENSHOT_SIZE
    return x * DISPLAY_SIZE[0] // width, y * DISPLAY_SIZE[1] // height

def to_screenshot(x: int, y: int) -> tuple[int, int]:
    width, height = DISPLAY_SIZE
    return x * SCREENSHOT_SIZE[0] // width, y * SCREENSHOT_SIZE[1] // height
```

TypeScript, with the sizes held as `{ width, height }` objects, writes the same ratio as `Math.floor((x * DISPLAY_SIZE.width) / width)`. For a shared test, screenshot point `[640, 360]` must become display point `[1280, 720]`.